**So if a detail is missing, Claude isn't supposed to quietly fill in a plausible figure and price the proposal on it? Asking about the proposal-builder skill in Anthropic's Small Business plugin.**

Correct. The proposal-builder skill's instruction is "Never guess silently." Its reasoning is that a number with an invisible assumption behind it is the mechanism by which a profitable job becomes a loss. Assumptions themselves are allowed, provided they are visible. For any missing detail that affects a proposal, Claude is told either to ask the owner, when the answer materially changes the price and can be obtained quickly, or to write the assumption into the customer-visible proposal text when the job needs to move.